Everything in a ski resort operator's data stack arrives through scheduled downloads, and its developer wants records of staff Cowork and Claude Code conversations to arrive that way too, with no new listener to host.

The Compliance API session endpoints, available only to Claude Enterprise organizations, match that pattern. Both the local family (sessions on users' machines) and the remote family (sessions in the cloud) are pull-based: the job queries and exports over HTTPS from Anthropic-hosted infrastructure, using the existing Compliance Access Key with the `read:compliance_user_data` scope.

OpenTelemetry logging, the alternative for Cowork and Claude Code, runs in the opposite direction. It pushes data to an OTLP collector, an admin first has to configure an OTLP endpoint and content-capture settings, and the resort would operate the collector and storage itself. For retrieving session content, Anthropic recommends the Compliance API.